**The chunk-summarization prompt in the Claude Cookbook RAG guide**

The chunk-summarization prompt in the Claude Cookbook retrieval augmented generation (RAG) guide (July 2, 2024) is a Python f-string sent to `claude-haiku-5-5`. It provides a short description of the overall knowledge base, followed by the chunk's heading and text:

```
Context about the knowledge base:
{knowledge_base_context}
Content to summarize:
Heading: {doc["chunk_heading"]}
{doc["text"]}
```

It then requests a 2-3 sentence summary of the key points and explains that the summary will be a key part of the search pipeline when answering user queries.